**IT is moving us to Bedrock for the Claude Office add-ins and I'm nervous. Will Claude still edit my formulas and sort through my inbox, or does it turn read-only?**

Those core abilities stay. In Claude for M365, three groups of features work both with a Claude account and through a third-party platform such as Amazon Bedrock, Google Cloud Vertex AI, Microsoft Foundry, or an LLM gateway:

- chatting with your spreadsheet, deck, document, or email
- reading and editing cells, slides, formulas, and document text
- reading, searching, and triaging your mailbox and calendar in Outlook

So Claude can still change a formula in Excel or triage mail in Outlook after the move. Other features do differ by connection path, such as dictation and web search.